**Reading the event stream directly: parse strictly, then validate**

A client that consumes Claude API server-sent events itself, for example through cURL, joins the tool-input fragments, runs a strict `JSON.parse` over them and then checks the outcome against the tool's schema. A hand-written loop on an SDK already has a parsed object and only needs the schema check: explicit type checks or a pydantic model in Python, `schema.safeParse(block.input)` in TypeScript. Input that fails the schema gets the same treatment as invalid JSON. This work falls to the developer whenever a tool sets `eager_input_streaming` and no helper validates it.